**Our logs say nearly every customer request has a user profile ID, yet the usage report still shows unattributed usage. And a colleague's report has nothing but the unattributed row. What gives?**

In the Usage and Cost Analytics API (beta), grouping with `group_by[]=user_profile_id` gives a row where `user_profile_id` is `null`. That row also counts usage that isn't a request, such as code execution container time. To separate it out, also group by `product` and ignore rows whose `product` is `null`.

A report with only a `null` row might be leaving out your user profiles, so use other checks. You can count IDs in your logs, test each code path with a malformed and a real ID, spot-check the Claude Console **Logs** page (Claude API), or ask your account team.